**What's mcpdo's daemon, security-wise? What stops someone else from using it?**

In MCP Inspector v2, the mcpdo daemon is a long-lived process, and it holds live connections while it runs. That persistence is why it counts as its own part of the Inspector's threat model, next to the web backend, Docker, secret storage and stdio servers. Two protections guard it. One is a token, and the other is same-user file permissions. When you assess a machine where mcpdo is in use, remember that there is a running process with open connections on it, and that the token and those file permissions are the controls protecting it.